To hand a tool's output back to Claude, the app pairs it with the call that asked for it: the same identifier appears as `id` on the `tool_use` block and as `tool_use_id` on the `tool_result` block. The assistant turn ahead of the result is Claude's previous response, unshortened, with thinking blocks kept. Progress updates, shown by a beta Messages API setting, are among those thinking blocks. A Python sketch of the two turns:

```python
tool_use_id = "toolu_01D7FLrfh4GYq7yT1ULFeyMV"

assistant_turn = {
    "role": "assistant",
    # Keep any thinking blocks from the response in this list
    "content": [
        {
            "type": "tool_use",
            "id": tool_use_id,
            "name": "read_file",
            "input": {"path": "session.py"},
        }
    ],
}

result_turn = {
    "role": "user",
    "content": [
        {
            "type": "tool_result",
            "tool_use_id": tool_use_id,
            "content": "def retry(): ...",
        }
    ],
}
```